**We're approved for EFS, so why does the list request return nothing?**

*Anthropic approved our organization to offer Enterprise Frontier Safeguards, and our customers go through us. I figured approval was enough, but asking for the newest eligibility list version gives an empty `data` list.*

Approval is only half of what the download requires. Your organization must be approved to offer Enterprise Frontier Safeguards (EFS) and must also have accepted the EFS terms. Confirm both. Also check the credential on the request: it must not come from your internal organization.

The same checks apply when that request returns a 404 error. If the error remains, or the list is empty, ask your Anthropic account team. All of this assumes your customers don't apply to Anthropic directly; if they do, you don't get the list and the 404 is expected.